**Revoke API Key and 5xx errors**

Revoke API Key (`POST /v1/organizations/api_keys/{api_key_id}/revoke`) is the Claude API endpoint that permanently turns off an API key, with no undo. A 5xx error from this endpoint does not confirm that the key was revoked. The API key might still work after such a response, so the correct step is to send the revoke request again.